**Q: I'm new to this and trying to work out which Rust SDK version I need. I want to call claude-opus-5-6, and a coworker mentioned "thinking titles." When did those show up?**

Version 0.4.0 of the Anthropic SDK for Rust, released on 2026-12-21, is the one you're after. It added two model IDs, `claude-opus-5-6` and `claude-sonnet-5-6`. Thinking titles came in the same release, and they were added as a beta feature. That version also introduced the `schema_enforcement_failed` stop reason, so code that inspects why a response stopped has one more value to consider. A day later, on 2026-12-22, version 0.5.0 added `schema_enforcement_failed` to the beta `stop_details` types as well.